**Q: Am I right that "Get plan usage" shows up under two different classic Zoom scopes?**

Yes. Zoom's classic OAuth scopes associate "Get plan usage" with both `account:master` and `billing:master`, and "List upcoming renewal accounts" is likewise listed under both. This is how they appear in the classic scopes reference of the Zoom plugin in Anthropic's knowledge-work-plugins repository. The two scopes sit in different categories: `account:master` is in Account and is described as "View and manage sub accounts", while `billing:master` is in Billing and is described as "View and manage sub account's billing info".